**Q: Can the assistant in the FreshTrak app fill out my SNAP or Medicaid paperwork?**

Not according to Anthropic's case study of Mid-Ohio Food Collective. The assistant itself was still planned, with a central Ohio pilot being scoped. Built on the Claude Developer Platform for the FreshTrak mobile app, it was meant to help people needing housing, rent, food and childcare assistance find resources in their own language, understand what each program asks of them, and coordinate care through the Food Collective's 211 and housing data connections. Help preparing paperwork for SNAP, Medicaid, housing and utility assistance was a future capability. The team was working to build, test and validate it with the agencies involved, to see whether it works and belongs in the platform.